The review copy of the Enterprise Frontier Safeguards (EFS) CloudFormation template for a customer-held Amazon S3 bucket, published in Anthropic's documentation, exists so that each role's full policy can be read. It must not be deployed. Its trust policies contain a stand-in where Anthropic's AWS organization ID belongs:

```yaml
aws:PrincipalOrgID: o-xxxxxxxxxx
```

The deployable version is the file that the Claude Console gives.